**Need a thorough vulnerability audit of a repo, run when I ask for it. Which Claude Code tool?**

Use the Claude Security plugin, the on-demand deep-scan layer among Claude's security tools. It runs a multi-agent scan, in which several Claude agents share the work, over either a whole repository or a diff, such as a branch's changes, a pull request's changes, or a single commit. You get findings that have been independently reviewed, plus patches for the findings you choose, and you review and apply those patches yourself. Change scans and patches require Git, while a full scan works in any directory. Scan only code that you own or have permission to test.